An announcement reaches Lucía, a merchandising planner at a clothing brand: the company's Databricks data is now available in Claude. She opens a chat, asks about last season's sell-through, and finds that Claude has no access to the tables. She hasn't changed anything in her own Claude account.

One step is still hers. When an organization owner adds the Databricks connectors to Claude, each individual user still has to connect each one from their own connectors. If the owner added all three servers, Lucía connects three: the Genie Agent Server for plain English questions translated into SQL, the Functions Server for Unity Catalog functions (the company's custom Python or SQL logic), and the AI Search Server for semantic search. On Claude.ai and Claude Desktop, authentication is handled via OAuth. Signed in with her own Databricks account, Claude reaches only what that account may use in Unity Catalog.